A novelist wants a skill, meaning reusable instructions for Claude, that captures her prose style. Her assistant wants another that pulls figures out of royalty statements. Both ask whether they must set up tests. The `skill-creator` skill, in the skill-creator plugin of anthropics/claude-plugins-official, gives a different default for each, based on the kind of output.

According to it, skills with objectively verifiable outputs benefit from test cases; its examples are file transforms, data extraction, code generation and fixed workflow steps. Skills with subjective outputs, such as writing style or art, often don't need them. The royalty skill is data extraction, so Claude would suggest test cases. The style skill is subjective, so Claude would suggest they may be unnecessary. Claude suggests the appropriate default, but the user decides, so the novelist can still ask for tests.